**Is there a dashboard in the Claude Console that breaks spend down by project tag?**

*I've clicked through the Console and can't find our `cost_code` labels anywhere.*

Project tags are a Claude Enterprise feature, so the view is in claude.ai. A project tag is a label on a claude.ai project, made of a tag key such as `cost_code` and a value such as `CC-4410`.

Go to **Organization settings**, open the spend by project or tag page at `https://claude.ai/admin-settings/usage/projects`, and group by your tag key. You then see usage and cost totaled for each value. Those totals count tags on chats and sessions along with tags on projects.

A Claude Console organization works differently: it breaks down cost by workspace with the Usage and Cost Analytics API.